Yusuf installed Claude Desktop a long while ago and hasn't updated it. A colleague shows him an iPhone app running live beside a Claude conversation, but on his Mac the same request for his prayer-times app brings up no such view.

His colleague is using the iOS Simulator pane, in public beta in Claude Code Desktop on macOS. It requires Claude Desktop v1.24012.0 or later. To get there, Yusuf does the following:

1. Open **Claude > Check for Updates…**.
2. Restart the app.

Version 1.24012.0 is the minimum for the pane itself. Some simulators need newer builds: an iPhone Duo needs v4.29.0 or later, and an Apple TV or Apple Vision Pro needs v18.35363.0 or later.